**Branching from the middle of a conversation**

Sometimes a user wants to go back to an earlier turn and continue from there, leaving later turns behind. The Claude Agent SDK for Python handles this in two steps. First, read the stored conversation and take the chosen message's UUID from `get_session_messages()[i].uuid`. Second, give that UUID to `fork_session()` as `up_to_message_id`. The chosen message itself is included in the fork. Both functions arrived in `claude-agent-sdk` v0.1.51.

```python
cut = get_session_messages(session_id, directory=project_dir)[i].uuid
branch = fork_session(session_id, directory=project_dir, up_to_message_id=cut)
```

`i` is the index of the last message to keep. Omitting the argument copies the whole history.